A quality lead at an advisory firm is arguing for a higher bar on AI-assisted answers, and her team asks why a large legal and tax information company holds its own tools to such a strict standard. Thomson Reuters CTO Joel Hron gave the reason in Anthropic's case study: "The risk of providing wrong advice is substantial, so our quality thresholds are extraordinarily high." Anthropic's account says Claude consistently met those rigorous standards, which was one of three factors in Thomson Reuters choosing Claude in Amazon Bedrock.

Hron also credited the working relationship. "The partnership with Anthropic has been exceptional—their guidance and support have helped our engineering teams maximize the models," he said. By his account, Thomson Reuters' engineers got more from Claude because Anthropic advised and supported them.